A revenue operations lead is deciding whether reps may let Claude add people to the shared workspace. She worries about records appearing unannounced or carrying made-up email addresses.

The saving rules in the contact-research skill of the Common Room plugin (anthropics/knowledge-work-plugins) speak to both worries. The skill gives Claude these instructions:

- Ask before every write, and show the fields and values.
- Never invent contact details.
- Report what was saved and anything rejected, with the reason.

Under these rules a rep sees the exact values before anything is written to Common Room, and each further write needs its own confirmation. An email address that no lookup returned is not to be guessed. If part of a save is rejected, the rep is told what was rejected and why. Seeing the values first matters because saving an existing contact updates it.